Brendon Geils, founder and CEO of Athena Intelligence, explained the startup's choice of model in Anthropic's case study on the company. "We needed a model that could reason through ambiguity, follow complex instructions, maintain quality across long workflows, and explain its reasoning within strict compliance frameworks," he said. His conclusion was: "Claude was the best fit."